**Should the client swap its token after the browser step?**

Jun develops an MCP client for a terminal assistant. A server asked his user to visit a web page and link a cloud storage account. Jun started writing code to capture a new credential from that page and replace the one his client sends to the server.

That code is unnecessary. The server used URL mode elicitation, the Model Context Protocol feature (specification 2026-07-28) for sending users to an external URL for interactions that bypass the client. During it, the MCP client's bearer token, which belongs to MCP authorization, remains unchanged. The client's only responsibility is to give the user context about the URL the server wants them to open.

In practice, Jun's client must make clear which server is asking, clearly display the target domain or host, and gather consent before navigating. URL mode may change in later protocol revisions.